**So Lindy's position is that its agents help existing staff rather than replace them, correct?**

Correct, and Lindy attributes that view to its customers. Everett Butler, Head of Marketing at the AI agent platform, said in Anthropic's case study: "Our customers consistently tell us that Lindy doesn't replace team members—it makes existing teams more effective." Butler also credited the model behind the agents, saying, "Claude has been pivotal in making our AI agents feel more human, more helpful, and more trustworthy." Both statements are Butler's own claims on behalf of Lindy.